`lookalike-prospect`, included in the Lusha plugin for Claude, works in two steps. It first finds companies or contacts that are similar to a set of references, and it then enriches the results with verified phone numbers. The component is meant for requests such as "find companies like my best customers". Lusha is a B2B database and sales intelligence platform.